**Q: I'm looking for a "disconnect bucket" button for EFS in the Claude Console. What am I missing?**

You do it by choosing a different card. Open the workspace's Data retention page, select any card other than **Enterprise Frontier Safeguards**, and save. That takes your customer-owned Amazon S3 bucket off the workspace, and a workspace that stops sending Sealed Safety Data to your bucket leaves Enterprise Frontier Safeguards (EFS, in beta). Watch for one side effect: by default, the **Anthropic managed** card turns Anthropic Human Review back on. Repeat this in each workspace that uses the bucket. After the last one, the bucket shows as **Draining** in **Storage destinations**, and you need to keep it and Anthropic's access to it during that status.